**Question:** What does a bare-bones tool-calling loop look like with the Anthropic Python SDK? And do I keep the thinking blocks in history?

**Answer:** Keep them. The Claude Cookbook's baseline Claude API agent loop appends the reply's entire `m.content`, thinking blocks included, as the assistant turn:

```python
m = client.messages.create(
    **cfg.kwargs(), max_tokens=MAX_TOKENS, system=prompt, tools=tools, messages=history
)
history.append({"role": "assistant", "content": m.content})  # thinking blocks included
uses = [b for b in m.content if b.type == "tool_use"]
```

Here `cfg` is the cookbook's own config object, which sets the model, effort and thinking. The loop then runs each requested tool in `uses`, sends the results back, and repeats until the model records an answer by calling one of the example's answer-recording tools. No latency lever is applied in this version.